Anthropic's "Complete Guide to Building Skills for Claude" can be read along two paths. Skills are folders of instructions that teach Claude specific tasks or workflows. People building standalone skills are told to focus on Fundamentals, Planning and Design, and categories 1-2. People enhancing an MCP integration are pointed to the "Skills + MCP" section and category 3. Both paths share the same technical requirements, and readers choose what is relevant to their use case.